Tool search with deferred loading, on the Claude API, loads a tool's definition only when it is needed, which saves input tokens on large tool catalogs. Not every tool should be deferred. Leave your 3 to 5 most used tools loaded and apply `defer_loading` to the extras. Claude can then call those frequent tools directly, with no search step beforehand.